A race condition arises when an application hands work to a Claude Managed Agents session (beta) before it is listening: events emitted ahead of the stream's opening are not delivered on that stream. The fix is to open the stream and only then send the message. With the Python SDK, that means indenting `client.beta.sessions.events.send(...)` under the `client.beta.sessions.events.stream(...)` context manager.

```python
with client.beta.sessions.events.stream(session.id) as stream:
    client.beta.sessions.events.send(
        session.id,
        events=[
            {
                "type": "user.message",
                "content": [{"type": "text", "text": "List the failing tests"}],
            },
        ],
    )
    for event in stream:
        if event.type == "session.status_idle":
            break
```